To tell a per-session container which session, work item and environment it serves, a self-hosted Claude Managed Agents orchestrator reads three values from the polled `work` item. The session's identifier is nested one level down, at `work.data.id`, and becomes `ANTHROPIC_SESSION_ID`. The item's own identifier is at the top level, `work.id`, and becomes `ANTHROPIC_WORK_ID`. The third, `work.environment_id`, fills `ANTHROPIC_ENVIRONMENT_ID`. One more setting needs no lookup on the item: forward the API base URL as is, under the name `ANTHROPIC_BASE_URL`.